Refusal billing on Claude Platform turns on timing first and category second. A refusal is a request that the model declines, and it arrives either before any output or partway through the response. One that arrives partway through is billed in every category. One that arrives before any output is billed or not according to its category, which the response gives in `stop_details.category`. The set of billed categories can change, and the same rules hold on every platform.